To get a clean slate, the technical founder of a sheet-music scanning app plans to delete a security sign-off that still has time left and enter a fresh one straight away.

On the Security posture page in claude.ai, that sign-off is an attestation on a control, and deleting it is called clearing. The plan has two costs. Clearing stops an attestation that is currently in effect, and it permanently removes the comment stored with it, including one that she cannot see.

The second half of her plan is not guaranteed either. Once an attestation is cleared, the page does not always let a member attest on that control again. When a message about a comment is what blocks her save, she should follow that message's first step, either a reload or a call to her Anthropic account team, and leave the attestation uncleared.